A property-management app answers tenant questions for many landlords using Claude on Amazon Bedrock. Its router has to handle landlords on the ordinary storage arrangement, and a developer proposes a shared catch-all project for them, mirroring the Claude Platform idea of a workspace without EFS.

Enterprise Frontier Safeguards (EFS) keeps retained prompts and responses in storage the customer controls. Where Claude Platform instructions describe a workspace without EFS, a Bedrock platform sends the request without a project. No catch-all project is needed.

The router omits the project ID from wherever its API takes it: the `anthropic-workspace-id` header for Messages, the `X-Amzn-Bedrock-ProjectIdentifier` header for `InvokeModel`, or `projectIdentifier` in the body for `Converse`. It still sends `user_profile_id`. That branch should cover only non-EFS landlords, because a request naming no project can be served without EFS and with no error.